**Strict tool use: per-request ceiling by Sonnet version**

Strict tool use is subject to schema complexity limits, one of which caps how many strict tools a single request can contain. The cap depends on the model:

* Claude Sonnet 5.5: 20 strict tools
* Claude Sonnet 5.6: 256 strict tools

The larger number is one part of the higher schema complexity limits on Claude Sonnet 5.6. A request with 100 strict tools, for example, fits within the limit on Claude Sonnet 5.6 and exceeds it on Claude Sonnet 5.5.